Telling Zoom Video SDK live transcription on Windows which language is being spoken requires a language object taken from the list that `manager->GetAvailableLanguages()` returns, where `manager` is the `TranscriptionManager` from the Zoom plugin's example. Each entry `lang` is tested by ID, here for English, and the match is applied:

```cpp
if (wcscmp(lang->getLTTLanguageID(), L"en") == 0) {
    manager->SetSpokenLanguage(lang);
    break;
}
```

The plugin's guide in anthropics/knowledge-work-plugins offers this as the fix for the "Wrong Language" issue, which it attributes to an incorrectly set spoken language.